# Timeline of a research turn: Chat SDK × Claude Managed Agents quickstart

This sequence follows one question through the browser research chat in `managed-agents/chat-sdk` (`anthropics/claude-quickstarts`).

1. **The response opens.** `useChat` POSTs to `/api/chat` and the web adapter opens a response stream. From this moment `useChat` reports a `status` of `"streaming"`, derived from the response itself. The page shows its working indicator from that value, since `startTyping` does nothing in the web adapter.
2. **The bridge listens, then speaks.** `src/managed-agents.ts` calls `events.stream()` ahead of `events.send()`. Events emitted before a stream opens are not delivered on it, so the opposite order can miss how the turn begins.
3. **The agent acknowledges.** An "on it" reply, prompted in `setup/agent-config.ts`, arrives as a real `agent.message`. It is the durable sign of progress.
4. **Research runs.** `status` holds at `"streaming"` throughout and stays there until the turn ends.
5. **The card closes the turn.** If the turn called `web_search`, `runTurn` posts a Chat SDK card defined as JSX in `src/card.tsx` (`@jsxImportSource chat`), with a `fallbackText` and a `LinkButton` to the session's Console trace.
6. **A later reload replays the chat.** The acknowledgment comes back from the session's event log like any other `agent.message`. The card was never written to that log, because it is not an `agent.message`. `/api/history` derives it again from the turn's `agent.tool_use` events and `processed_at` timestamps, so the log remains the single source of truth.